**Q: I'm new to Claude Tag. If I have a valid `plugin_` ID, can I put it into any Bundle's list, along with as many others as I like?**

Don't count on it. A Claude Tag Bundle gives Claude tools in the Slack channels and workspaces it's attached to, and Bundles have rules and limits. They cover which plugins you can add, entry rules, and limits. The Claude Tag API refuses to add a plugin that doesn't meet the conditions for adding plugins.

You can run into this after a removal too: the API can't add some removed plugins back, such as one limited to a group of members. Check the Claude Tag Bundle rules and limits reference before scripting updates. The Claude Tag API is in beta and open to Claude Enterprise organizations only.